Claude.ai's path-aware `auth_server_metadata` discovery fallback is the subject of a draft deprecation announcement in Anthropic's anthropics/claude-ai-mcp GitHub repository, the communication hub for Model Context Protocol (MCP) integration in Claude.ai. The draft gives an effective date of January 8, 2026. From that date, it says, Claude.ai no longer attempts path-aware authorization server metadata discovery for MCP servers that do not implement Protected Resource Metadata (PRM). The condition is specific: the removal applies to servers without PRM.